**The MIME type `text/html;profile=mcp-app`**

`text/html;profile=mcp-app` is the required MIME type for the resource that serves an MCP App's HTML, the interactive UI an MCP server renders inside a Claude conversation. Developers using the JavaScript MCP Apps SDK don't have to type the string by hand. Registering the resource through `registerAppResource` sets it, and wherever code needs the value, as in `mimeType: RESOURCE_MIME_TYPE`, the SDK offers it under the exported name `RESOURCE_MIME_TYPE`.